`usage.server_tool_use.web_search_requests` in a Claude Messages API response gives the number of web searches for that response. It sits in the `usage` object next to the token counts:

```json
{
  "usage": {
    "input_tokens": 105,
    "output_tokens": 6039,
    "cache_read_input_tokens": 7123,
    "cache_creation_input_tokens": 7345,
    "server_tool_use": {
      "web_search_requests": 1
    }
  }
}
```

This example reports one search by the web search tool, which is charged in addition to the tokens listed.